**Q: I keep patching thinking-signature 400s on Claude Mythos 5.2 one conversation at a time, and they come back. How do I end this for good?**

Stop modifying history. On Claude Mythos 5.2, replaying an edited transcript with thinking blocks produces `Invalid signature in thinking block ... bound to a different conversation`, and stripping blocks is only a one-time recovery. The durable design is a transcript that only grows at the end.

The Claude API gives you four substitutes for editing:

- mid-conversation `role: "system"` messages or tool-change messages
- turn-scoped `clear_at` reminders, which you never delete from the history
- server-side context editing
- summary-only compaction

Find every place where your code rewrites or removes an earlier message, and replace it with one of these.